**Is Consensus for Claude meant only for professional academics? I teach high school and just want answers backed by real studies.**

It isn't limited to academics. According to its Claude marketplace listing, Consensus is built for students, researchers, clinicians, educators, and anyone who wants answers grounded in published research. Educators are named directly, and the last category is broad enough to include people outside any of those roles. Questions are asked in plain language, and the Consensus connector returns relevant studies from academic papers so that Claude's answer can cite them. A teacher could use it, for instance, to find studies on a science or health topic before preparing a lesson.